**Canopy build plan: quick actions**

Quick actions in the Canopy build plan (`prompts/canopy/BUILD_PLAN.md`, in Anthropic's archived `riv2025-long-horizon-coding-agent-demo` repository) are short routes to common edits in the JIRA-like app. Inline editing lets a user click an issue summary to edit it and click away to save. Quick status change uses a dropdown in the card or row. Quick assign reassigns an issue through a click on the avatar, and quick add is a + button in column headers for adding issues.